**Bringing earlier third-party sessions into an organization's session store**

A computer in a third-party (3P) deployment of Claude Desktop may hold sessions saved before any organization ID was configured. Since 2026-09-02, the app has been able to copy them into the organization's session store by itself: a single background copy per device, which continues at the next launch if quitting interrupts it and does not depend on `claudeAiImport.enabled`. Two conditions apply. `deploymentOrganizationUuid` must be set, and the beta key that v1.44121.1 introduced, `claudeAiImport.automatic3pImport`, must be `true`.